Sellers who ship with DHL, DPD, GLS, Sendcloud or Shipcloud can connect those services to Claude with ready-made connectors, and the same holds for the shops and marketplaces where they sell: Amazon Seller Central, eBay, Etsy, Kaufland, Magento, Mercado Libre, Vinted and WooCommerce. All thirteen are named on the Claude marketplace listing for AnythingMCP, the plugin that turns existing business APIs into tools Claude can use without the user writing a connector.